Better C-Suite escalations, smoother work handoffs and automated routing of requests to the right projects and processes were the results that Anthropic's customer story attributed to one unnamed global media and entertainment company. That company had wanted to streamline its roadmapping and project planning workflows, and the platform it turned to was Asana.